**Retrieving web content under zero data retention**

Having Claude retrieve web content through the Messages API can stay within Legacy zero data retention (ZDR) or the beta Enterprise Frontier Safeguards ZDR, with two cautions. First, dynamic filtering relies on code execution and removes eligibility unless the tool definition disables it:

```json
"allowed_callers": ["direct"]
```

Second, the sites being fetched follow their own policies and might keep fetched URLs and request metadata. The feature is the web fetch tool (`web_fetch`), which is marked "No" for HIPAA readiness. Dynamic filtering is the default from `web_fetch_20260209` onward.